The full traffic frame, meaning the complete distribution of requests an app receives, is the only basis on which a difficulty router can be priced in a Claude cost search. Evaluated on a hard subset, such a router defeats itself: everything routes to the big model, and the routing overhead is paid for nothing. Its savings exist only across the whole distribution. Even there, they remain paper-only until the router's predictor has been tested.